**Q: I see `credential_rotated` on an MCP directory listing event in the Claude Compliance API, but I'm fairly sure we had never stored a credential there. What's going on?**

That can happen. On an `mcp_directory_server_updated` activity in `GET /v1/compliance/activities`, the `action` values normally read as follows: `credential_set` means a sign-in credential was stored for the MCP (Model Context Protocol) directory listing, `credential_rotated` means a stored credential was replaced, and `credential_cleared` means a stored credential was removed.

The meanings are looser when it isn't known what was stored before. In that case `credential_rotated` can mean a credential stored for the first time, which fits your situation. Similarly, `credential_set` can refer to a client ID that was already there, and `credential_cleared` can refer to removing something that wasn't there.